**Multi-step tool use on Bedrock: what's the exit condition for the loop in the course's code?**

The stop reason. In Claude Academy's "Claude with Amazon Bedrock" course, the Python function `run_conversation` passes the tool schemas (JSON definitions of each tool's parameters) to the course's `chat` function and repeats. It keeps going for as long as the stop reason comes back as `"tool_use"`, and it exits once the stop reason is anything else.

The course's reminder example shows a request that needs more than one tool call: it uses `get_current_datetime`, then `add_duration_to_datetime`, then `set_reminder`. The loop's exit doesn't depend on counting those calls, only on the stop reason no longer being `"tool_use"`.